**`plugin_name_taken`**

`plugin_name_taken` is the error code that the Plugins API's Create Plugin endpoint (`POST /v1/organizations/plugins`) returns, with HTTP status 409, when the marketplace already holds the name of the Plugin being uploaded. That name comes from the `name` in the Plugin's manifest, `.claude-plugin/plugin.json`. The response's `details.plugin_id` gives the ID of the Plugin that holds the name, but this field can be absent. The Plugins API is available to Claude Enterprise organizations only, not to Claude Platform (Claude Console) organizations or organizations with HIPAA readiness enabled.